**Q: Our security team wants to see what Claude Cowork is doing across the company without learning yet another console. Is there a way to get that activity into our own tools?**

Yes, use OpenTelemetry (OTel) monitoring for Claude Cowork, available on Team and Enterprise plans. It gives security and operations teams a real-time stream of structured Cowork events that they route into the SIEM and observability tools they already run.

OTel monitoring is the right choice for four kinds of work: security monitoring and incident investigation, tracking tool and file access patterns across the organization, cost and performance analysis, and building dashboards and alerts in an existing pipeline. Events start flowing only after an admin configures an OTLP endpoint, which is the URL of your OpenTelemetry collector.